`autoInstallIdeExtension`, `claudeInChromeDefaultEnabled`, `copyFullResponse`, `copyOnSelect`, `defaultToAgentsView` and `diffTool` are global config keys in Claude Code. Global config keys are a short group of options that Claude Code keeps in `~/.claude.json` rather than in a settings file. Save these six there, because Claude Code ignores them in `settings.json`. Claude Code and the `/config` command write most global config keys for you, and you can also edit them by hand.

```json
{
  "diffTool": "terminal",
  "copyOnSelect": false
}
```

The example belongs in `~/.claude.json`.